**Signing in to Claude Code through a required gateway**

Managed settings can require Claude Code users to sign in via the Claude apps gateway, a self-hosted server that administrators use to apply SSO and policy. In that situation three conditions govern the command-line sign-in: a terminal, Claude Code v2.1.316 or later, and no flags. The command to run is plain `claude auth login`. It may point you to `/login`, and the place to type that is inside `claude`, not the shell.

```bash
claude auth login
```